DataSource, ArrayStore, LocalStore, ODataStore and CustomStore are parts of the DevExtreme data layer. A developer who needs to configure any of them, whether in Angular, React, Vue, jQuery or ASP.NET Core Controls, can turn to a skill in DevExpress's Dx Devextreme plugin in the Claude marketplace. The skill for this data-layer work is devextreme-datasource.